**What "Introduction to subagents" teaches**

The Claude Academy course "Introduction to subagents" covers four skills related to Claude Code subagents, the isolated assistants that handle delegated tasks. Learners come away able to explain how subagents work, create custom subagents by asking Claude to write them, design reliable subagents, and decide when subagents help most while recognizing the common anti-patterns to avoid.